**Migrating a server that never had restrictions**

An indie game studio built a lore assistant that gives Claude every tool on its remote wiki server. While moving off the deprecated beta header `mcp-client-2025-04-04`, the developer notices that the server entry has no `tool_configuration` at all, and wonders whether there is anything to convert.

There is still one thing to add. With the MCP connector, the beta Messages API feature for remote Model Context Protocol (MCP) servers, requests under `mcp-client-2025-11-20` pair `mcp_servers` with a matching MCPToolset in `tools`. An old server without `tool_configuration` had all its tools enabled. The equivalent is a toolset that leaves out both `default_config` and `configs`:

```json
{
  "tools": [
    {"type": "mcp_toolset", "mcp_server_name": "lore-wiki"}
  ]
}
```

The value `lore-wiki` matches the `name` in the studio's `mcp_servers` entry, and the wiki tools need no individual listing.